**`POST /composite` and `POST /composite/batch` in Salesforce**

`POST /composite` runs up to 25 subrequests that can cross-reference each other, with a later subrequest reading a prior result through `@{RefId.fieldPath}`. `POST /composite/batch` also takes up to 25 subrequests, but they are independent, with no cross-references and no transaction. The API reference in the `salesforce-api` skill of Anthropic's claude-tag-plugins repository gives these bodies, where `?` marks an optional key:

```
POST /composite
{allOrNone?, collateSubrequests?, compositeRequest:[{method, url, referenceId, body?, httpHeaders?}]}

POST /composite/batch
{batchRequests:[{method, url, richInput?}], haltOnError?}
```